**Writing `injection_location` in create and update requests**

`injection_location` (Java and PHP `injectionLocation`, C# and Go `InjectionLocation`) tells Claude Managed Agents (beta) which parts of a request may receive a vault credential's real secret. Write it out in full:

```json
{"header": true, "body": false}
```

Leaving the object out of a create request enables both locations, and an update alters only the fields it includes. Confirm beforehand that the service reads its key from a header. One that expects the key in the body gets the placeholder and rejects the request.